**Code sessions on a remote machine over SSH**

A machine learning engineer uses Claude Desktop on 3P on her laptop to work on a build server over SSH. Local sessions reach the model fine, but the remote one can't, even after IT pinned a proxy on the laptop.

In an SSH remote Code session, the agent (the Claude Code engine) takes no proxy from the device. It doesn't use the pinned key (`egressProxyUrl` or `egressProxyPacUrl`), the laptop's OS proxy settings, or proxy variables from Claude Code managed settings on the laptop.

What applies is the remote host's own network route, together with any Claude Code managed settings on that host. She sends the ticket to the build server's administrator, who checks how the server reaches the network and whether Claude Code managed settings are deployed there. More changes on the laptop would not reroute the session.